**Student here, sorry if this is basic. My code names a model like `claude-opus-5-6`. Is that the same thing as the "API version" people mention?**

They are separate things. The `model` argument picks which Claude model answers. The API version is a version of the Claude API itself, written as a date such as `2026-10-21`, and every request to the Claude API uses one. In the Anthropic Python SDK, it follows from the major version of the `anthropic` package: requests use the API version that was current when that major version was released.

```python
from anthropic import Anthropic

client = Anthropic()
message = client.messages.create(
    max_tokens=1024,
    messages=[{"role": "user", "content": "Hello, Claude"}],
    model="claude-opus-5-6",
)
```

Nothing in this call names an API version, yet the request still has one. SDK 2.0.0 is the first release to use `2026-10-21`.